**Q: Links for the 4.6, 4.7 and 4.8 system cards, please. How many are there in total?**

Four. Version 4.6 accounts for two of them, because Claude Opus 4.6 and Claude Sonnet 4.6 are documented separately. Claude Opus 4.7 and Claude Opus 4.8 add one each.

- Claude Sonnet 4.6: https://www.anthropic.com/claude-sonnet-4-6-system-card
- Claude Opus 4.6: https://www.anthropic.com/claude-opus-4-6-system-card
- Claude Opus 4.7: https://www.anthropic.com/claude-opus-4-7-system-card
- Claude Opus 4.8: https://www.anthropic.com/claude-opus-4-8-system-card

Each link leads to Anthropic's detailed documentation of the one model named in it. All four addresses write the version number with a hyphen in place of the dot, as in `4-7` for 4.7.